**Checking credentials and connection for the PayPal plugin for Claude**

Someone configuring the PayPal plugin for Claude may want answers to three questions: whether the credentials check out, whether the MCP (Model Context Protocol) server connection works, and which environment is active. A single slash command in the plugin addresses all three by verifying the credentials, testing the connection and displaying the environment. Its name is `/setup`.